**Q: Last I checked, Claude capped images at 1568 px on the long side. Still true?**

Only for some models. There are two image tiers, and each sets two limits:

| Tier | Models | Max long edge | Max visual tokens |
|---|---|---|---|
| High-resolution | Claude 4.7 and later models | 2576 px | 4784 |
| Standard | All other models | 1568 px | 1568 |

The 1568 px figure you remember belongs to the standard tier. Claude 4.7 and later models accept a long edge up to 2576 px and up to 4784 visual tokens, where an image counts as `ceil(width / 28) * ceil(height / 28)` visual tokens. An image has to satisfy both limits of its tier to avoid being downscaled.